The Sales plugin for Claude handles a set of everyday selling tasks. It preps calls, summarizes and follows up, researches accounts, reviews deals and pipeline, and writes the forecast. To do this it draws on the tools a team already uses, namely its CRM (customer relationship management system), email, calendar and chat. Uploaded files can serve as the input instead.